A ski-resort concierge app runs Claude Mythos 5.1 on both Vertex and Amazon Bedrock, and routes some guests to Claude Fable 5.1. Its harness rewrites earlier messages. The Vertex traffic fails predictably with a thinking-signature 400, while the rest is hard to predict.

The history-editing check, which rejects a thinking block whose preceding conversation changed, has different reach per model and platform. Claude Mythos 5.1 enforces it on every account on the Claude API, Vertex and Foundry. For Claude Mythos 5.1 elsewhere, and for Claude Fable 5.1 and Claude Opus 5.5, the 400 is certain only when `thinking.block_binding.prefix_mismatch_behavior` is `"error"`. With the field unset, the 400 is possible but not guaranteed.

To expose the edits on Bedrock and on Claude Fable 5.1, the developer can set the field to `"error"`, which needs the beta `thinking-binding-controls-2026-08-01`, then fix the harness so it leaves history unchanged.